# Worked example: reading a Zoom "Validation Failed." response

Suppose a Zoom REST API request comes back with the body below, which appears in the common-errors reference of the partner-built Zoom plugin for Claude in Anthropic's knowledge-work-plugins repository.

```json
{
  "code": 300,
  "message": "Validation Failed.",
  "errors": [
    {
      "field": "start_time",
      "message": "Invalid field."
    },
    {
      "field": "type",
      "message": "Invalid field."
    }
  ]
}
```

A standard Zoom error carries only a numeric `code` and a `message`. This one is a validation error: code 300, the message "Validation Failed.", and an extra `errors` array naming each rejected `field` with its own `message`.

The reference's `handleApiResponse` helper surfaces those entries. When `response.ok` is false it parses the body, logs the HTTP status, logs every field error if `error.errors` is an array, and throws. A successful response is returned as parsed JSON.

```javascript
async function handleApiResponse(response) {
  if (!response.ok) {
    const error = await response.json();
    
    console.error(`API Error ${response.status}:`, error);
    
    // Check for validation errors
    if (error.errors && Array.isArray(error.errors)) {
      error.errors.forEach(err => {
        console.error(`- Field "${err.field}": ${err.message}`);
      });
    }
    
    throw new Error(`${error.code}: ${error.message}`);
  }
  
  return await response.json();
}
```

For this body the thrown message is `300: Validation Failed.`, and the log names two fields. According to the reference, an invalid `start_time` has the wrong format and should be written as `yyyy-MM-ddTHH:mm:ssZ`. An invalid `type` is an invalid meeting type, fixed by sending 1, 2, 3, or 8.

Before resending, the general advice for validation errors applies: check each field's format in the API documentation, confirm required fields are present, and make data types match (number vs string).